Claude Tag read-only mode refuses disconnecting a Slack workspace or Enterprise Grid in claude.ai. It does not block uninstalling Claude's Slack app. That uninstall is allowed while the mode is on, and it can disconnect a workspace and delete the workspace's data. The Claude Tag API that the mode accompanies is in beta and is available to Claude Enterprise organizations only.